Claude Academy's use cases, tutorials, and courses encourage learners to practice with Claude as they go, under Anthropic's principle that learning takes effort. The exercises encourage reflection and experimentation so that learners can discover what works best for them when using AI. In August 2026, Anthropic said it believed the Claude Academy experience at that time was the most rigid it would ever be. It expected Claude to let it deliver very personalized learning activities and exercises at a scale that hadn't been possible before.